An IT administrator at an architecture practice wants a project-tracking service to keep receiving Claude's session cookie, and she'd rather the cookie's value not be copied into the description of each request that goes to Anthropic.

Redaction in Claude Tag's self-hosted Agent Proxy (public beta, run in your own network for sessions in a self-hosted environment) does this. She sets the proxy so that its check, the description sent to Anthropic before forwarding, carries `redacted-by-agent-proxy` in place of a header or query value. The host and any request hook on the proxy's machine still get the real value.

Query value redaction is best effort. The settings don't apply to request paths or to GitHub traffic the proxy relays to Anthropic. Forwarded requests are unchanged, so in a request to one of Anthropic's own hosts, real values still reach Anthropic or the provider serving the site.